When one sub-transaction matches more than one rollup rule in TRES Finance, the same rule claims it every time. The engine produces this consistency by working through the rules singly, in order of their id, which is the primary key. That behavior is the stated reason why the tres-rollup-review skill, part of the TRES Finance plugin for Claude Code, treats overlap between rules as non-blocking.